**I've been using Claude Code for a while, and my team keeps its shared material in Box. A colleague told me that the Box plugin only does search, so I'd still have to leave Claude Code to tidy up folders. Is that right?**

No, search is only one part of it. According to its listing in the Claude plugin marketplace, the Box plugin lets you work with your Box content directly from Claude Code, and that covers searching files, organizing folders and collaborating with your team. The listing says you can do these things "without leaving your workflow", so folder organization is among the tasks it describes as available from Claude Code itself.